An event from March 2026 falls inside the training period of one version 5 Claude model and outside that of two others. Training data for Claude Opus 5 runs to May 2026, whereas for Claude Sonnet 5 and Claude Fable 5 it ends in January 2026, so those two may lack accurate information about the event. A shared version number does not guarantee a shared knowledge cutoff, the end date of a model's training data.